The Dreams research preview on Claude Platform widened its model support on October 1, 2026. The additions were one model each from three families: Claude Sonnet 5.5, Claude Opus 5.5, and Claude Fable 5.1. The announcement still labeled Dreams a research preview, so the new model support did not change that status.